Nobody at a small agricultural-advice startup has ever spoken to Anthropic directly; the team simply uses Claude through Google Cloud's Agent Platform. Now the founder wants encrypted copies of prompts and responses held in buckets in the startup's own project, and cannot tell where to begin.

What the founder wants is Enterprise Frontier Safeguards (EFS), in beta, and setup starts with a conversation. Customers contact their Anthropic account team for access and for the setup guide. A company without an account team, like this one, contacts the Anthropic sales team at https://claude.com/contact-sales instead.

Before writing, the founder should check every Google Cloud project involved. If data retention or data sharing is on for any Claude model in those projects, that must be the first thing the startup tells Anthropic.